Either a model identifier or a model alias can be used to look up a model through the Claude API's beta Get a Model endpoint, so an alias does not have to be converted before the call. Whichever form is at hand, it is supplied as a string in the last segment of the request path `/v1/models/{model_id}`. That segment is the path parameter named `model_id`.